The `k12-lesson-differentiation` skill, included with Claude for Teachers, delivers four documents in a single output turn: 1 teacher-facing differentiation plan and 3 student-ready tier documents. A tier is a version of the lesson for one proficiency level, below, at or above grade level. All four documents are editable and printable. Content that the tiers share is written only once, so the three versions cannot drift apart from one another.